**Code review: a shell script that deletes Claude API spend limits**

The script under review calls the Claude API's beta Delete Spend Limit endpoint and logs the result.

```bash
body=$(curl -s https://api.anthropic.com/v1/organizations/spend_limits/$SPEND_LIMIT_ID \
    -X DELETE \
    -H 'anthropic-version: 2026-10-21' \
    -H "Authorization: Bearer $ANTHROPIC_API_KEY")
echo "deleted $(echo "$body" | jq -r '.id')"
```

**Comment 1: deprecated field.** The log line reads `id`, which is deprecated in this response. Switch to `spend_limit_id`. Because `id` always holds the same value, the logged text will not change.

**Comment 2: success is assumed.** The script prints "deleted" whatever comes back. A successful call returns HTTP 200 and an object with `type`, `spend_limit_id` and the deprecated `id`, where `type` is always `"spend_limit_deleted"`. Test for that value before logging.

**Comment 3: failures are lost.** This endpoint places its own error codes at `error.details.error_code` in the response body, so print that field when the delete fails. The Claude API's general HTTP errors are also possible, so print the whole body as well.

**Comment 4: no change needed.** The `anthropic-version` header is an optional string here. Sending `2026-10-21` matches the API reference example, and the line can stay.

Suggested replacement for the last line:

```bash
if [ "$(echo "$body" | jq -r '.type')" = "spend_limit_deleted" ]; then
  echo "deleted $(echo "$body" | jq -r '.spend_limit_id')"
else
  echo "failed: $(echo "$body" | jq -r '.error.details.error_code')" >&2
  echo "$body" >&2
fi
```